**Q: I assumed that anything Anthropic calls a "Covered Model" is locked behind an approval program. Does that mean I can't use Claude Fable 5.2?**

Claude Fable 5.2 is generally available, as are Claude Fable 5.1 and Claude Fable 5. All three are Covered Models, which means Anthropic has designated them for additional safeguards, but the designation doesn't by itself restrict a model to approved partners. The three Fable models are offered in:

- the Claude applications
- Claude Platform
- Amazon Bedrock
- Google Cloud Agent Platform
- Microsoft Foundry

The Covered Model policies, including 30-day minimum retention by default, apply on each of these. The Covered Models limited to approved partners are Claude Mythos 5.2, Claude Mythos 5.1, and Claude Mythos 5.